**Jump host works in my Windows terminal but not in Claude Desktop**

*I installed Claude Desktop from the Microsoft Store and signed in with my Claude account. I thought it always ran my normal `ssh`, so why won't my `ProxyJump` setup work when I add an SSH connection?*

Desktop doesn't always run `ssh`. On Windows, when you sign in with a Claude account, Claude Desktop can connect SSH sessions (Claude Code running on a remote machine) with its own built-in SSH client, and a Microsoft Store install is one example of when that happens.

For setups such as `ProxyJump`, Kerberos, and SSH certificates configured with `CertificateFile`, connect through Microsoft's OpenSSH client instead of the built-in one.